# Design note: scoping a Claude Tag federated connection for a Slack Connect channel

**Context.** We want Claude Tag to use a Federated agent access connection in a Slack Connect channel, meaning a channel shared with another company. The connection arrives through a bundle, which can also contain other connectors and repositories.

**Decision 1: size the grant for the whole channel.** Claude can use the connection for every person it answers, including the partner's people and any guests. The identity token that Claude presents doesn't say who asked, so the agent gets only access we would hand to everyone in the channel. If we later use a public channel shared across workspaces, the audience widens, because sessions in other channels can use the same agent ID.

**Decision 2: use a minimal bundle.** Those same people can have Claude use whatever else is in the bundle. It will hold only connectors and repositories the partner may use.

**Decision 3: write instructions as if they will be read.** Anyone Claude answers there can have it repeat the instructions it follows, so they contain only what the partner may know.

**Decision 4: keep routines elsewhere.** In Slack Connect, or with a guest under **Channel only**, a routine can be refused an identity token despite a direct bundle attachment. Routines that need the connection go in a guest-free, unshared channel with the bundle attached directly.

**Decision 5: plan for a delay when withdrawing access.** An identity token lives 10 minutes and can't be revoked early. Claude stops using a removed gateway immediately, and a removed cloud role or authorization server within about a minute (current behavior, may change). A token issued before removal remains valid until it expires.